NetworkX, the Python library that holds the graph in memory in the Claude Cookbook knowledge graph guide, is fine up to a few hundred thousand edges. Past that size, the graph's schema maps directly onto a property graph database such as Neo4j or Neptune, or onto three Postgres tables. The move replaces only the persistence layer; the code that calls Claude for entity extraction and entity resolution does not change.